**I'd like to raise `effort` for hard questions and toggle `thinking` per request on the Claude API. Will prompt caching survive that?**

Only partly, at best. Changing `thinking` or the top-level `effort` setting always invalidates the messages cache, the tier that holds the conversation history. The effect on the tools and system tiers is model-specific. On models that render the thinking configuration ahead of tools and system, those caches are invalidated too.

Pin thinking and effort settings per route, so that requests sharing a cached prefix also share the same settings. Some models, including Claude Opus 5.6 and Claude Sonnet 5.6, offer a cache-preserving effort change through a system message in `messages[]`, behind the beta `mid-conversation-output-config-2026-07-01`.